A product manager at a language school has a wish list for online classes held on Zoom: live text, a sense of the students' mood, a recap, a homework list and other languages. Before writing tickets, she needs to know what data each feature consumes.

The AI Integration guide in the Zoom plugin (from Anthropic's knowledge-work-plugins repository) maps five AI use cases from input to output:

- Transcription takes an audio stream and produces real-time text.
- Sentiment takes audio or a transcript and produces mood indicators.
- Summarization takes a transcript and produces a meeting summary.
- Action items take a transcript and produce a task list.
- Translation takes audio or a transcript and produces multi-language output.

The mapping shows her the dependencies. Summarization and action items list only a transcript as input, while sentiment and translation can work from either audio or a transcript.